**Q: It looks to me like someone could register their own marketplace under our marketplace's name and pick up sec-default's exemption. Am I reading that correctly?**

You are. At `tool.register`, Claude Code's sec-default mod lets a `user`-tier plugin keep its name when its recorded id, `<name>@<marketplace>`, is one that managed `enabledPlugins` turn on. A person who registers a marketplace of their own under the organization's marketplace name gets an equal id, and with it the exemption. What the plugin gains is what every plugin had before this hold existed. An organization can close the gap today with `strictKnownMarketplaces` in managed settings, which allows no other marketplace source.